A first-year English teacher's lesson plan says "monitor students" under assessment. Her mentor asks how she will actually know who is ready to move on, and she has no specific answer.

Anthropic's `k12-lesson-differentiation` skill addresses this in rule R5 of its ELA reference, which requires a formative check in every differentiated lesson. The rule defines it as a concrete mid-lesson or end-of-lesson prompt to gauge readiness. A tiered exit ticket counts. "Monitor students" is named explicitly as something that does not.

The check has to appear in two places: the teacher plan and the per-level student materials for the below, at and above tiers. Its results have a job elsewhere in R5, since tier assignments must be explicitly revisable based on them. Replacing her two-word line with an exit ticket for each tier, listed in the plan and printed on the student pages, would satisfy the requirement.